**Q: A stakeholder wants our Zoom Contact Center app to read chat messages while the conversation is still going. How should I approach that request?**

Access to in-progress chat messages and other live interaction internals is a common Developer Forum ask, according to the Contact Center reference in the partner-built Zoom plugin for Claude, found in Anthropic's knowledge-work-plugins repository. Under "Data Availability Boundaries", the reference advises distinguishing near-real-time events from post-engagement reporting APIs. If the in-progress data surface you need is unavailable, set that expectation with your stakeholder early. The reference also recommends designing the workflow around the lifecycle events that are available and around finalized engagement data.